To keep one codebase for every cloud, the developer of a gym-workout planner limits it to Claude Sonnet and Claude Haiku models. His test fixtures simulate successful calls that return no text, and he needs to know which model and platform pairs to include.

The fixtures model classifier refusals in the Messages API, where a safety classifier declines a request. The relevant fields look like this:

```json
{ "content": [], "stop_reason": "refusal" }
```

Claude Sonnet 5.5 and Claude Haiku 5.5 are listed for these refusals on every platform, so they get fixtures everywhere. Claude Sonnet 5.6 is listed on all platforms but one: Amazon Bedrock. The similarly named Amazon Bedrock (bedrock-runtime) does list Claude Sonnet 5.6.

For recovery, Claude Haiku 5.5 has a limit. Only client-side fallback and the app's own retry on another model work, and a refusal has no fallback credit.